Self-healing systems with automatic remediation form the Advanced-tier recovery capability in Anthropic's guide "Zero Trust for AI agents." Advanced is aspirational for most organizations and the baseline for those with high-risk deployments or stringent regulatory requirements. At this tier, agents restart automatically on failure, circuit breakers isolate failing components, and replacement agents are provisioned automatically when recovery fails. The guide adds that the fundamentals still matter: "If you cannot reliably roll back to a known-good state, no amount of automation will save you."